**Q: I assumed the verification step in math-olympiad is a grader that runs some Python to check the proof and gives it a score. Is that how it works?**

No, on both counts. In step 4 of the math-olympiad skill (a plugin in anthropics/claude-plugins-official), the verifier uses no tools, and its job is to attack the proof, not to grade it. Each cleaned solution, meaning the final argument with the solver's thinking and false starts stripped out, goes to a fresh verifier agent. That agent's context contains only the problem statement and the cleaned solution. It runs specific failure patterns against the argument. The prompts for these verifiers are loaded from `references/adversarial_prompts.md`, and the full list of patterns is kept in `references/verifier_patterns.md`.